**My CTO asked what problem Claude user profiles solve. How do I put it in a paragraph?**

I get the mechanics but can't state the business reason.

**Answer:** The problem is shared enforcement. Anthropic runs automated safety classifiers over Claude API traffic. When your end customers use Claude through your product, their requests all arrive under your organization, so a single customer can trigger an enforcement action that covers the entire organization.

A user profile identifies one end customer to Anthropic. With a profile for each customer and its ID on that customer's requests, a safety restriction or ban can apply to the one profile instead of your organization. When it does, your other customers' requests are unaffected. Keep the word "can" in your summary: that is the accurate strength of the claim.